**Where in the response do I find the code that says a Compliance API delete didn't execute? `error.type` only shows `overloaded_error`.**

Look one level deeper, in `error.details.error_code`, where the value is `deletion_not_run`. The HTTP status is 503, the type is `overloaded_error`, and the message reads "The delete was not run, and nothing was deleted."

Two calls produce it when they could not run:

- `DELETE /v1/compliance/apps/projects/{project_id}` on a project in the new projects experience
- `DELETE /v1/compliance/apps/chats/files/{claude_file_id}` on one of that project's files

Branch on the code rather than the message, since messages might be reworded. "Nothing was deleted" also covers only this request: an earlier request for the same project might have removed some of its sessions.